The `defer_loading` option, when `true`, keeps a Model Context Protocol (MCP) tool's description from being sent to the model initially. It is used with the tool search tool, which searches across large tool sets. In the Claude Messages API's beta MCP connector it belongs in an `mcp_toolset`, either in `default_config` for all of a server's tools or in `configs` for one tool, and it defaults to `false`. Only `list_events` is deferred here:

```json
{
  "type": "mcp_toolset",
  "mcp_server_name": "google-calendar-mcp",
  "configs": {"list_events": {"defer_loading": true}}
}
```